**Making multi-line input configurable in Claude Code**

Users who write prompts across several lines in Claude Code and want to configure that input through keybindings gained a dedicated action for it on February 18, 2026. It shipped in version 2.1.47, and running `claude --version` shows which version is installed. The name of the keybinding action is `chat:newline`.